**Forty confirmation prompts for one loop**

Sofia leads QA at a game studio. Her agent writes a script that files one ticket per unique crash through a Model Context Protocol (MCP) server, and the app asks her to confirm each ticket. After the fortieth prompt, she asks the developer to turn confirmations off.

There is a better option in MCP programmatic tool calling, where model-written code runs in a sandbox and the host brokers its tool calls. The host may grant categorical approval rather than prompting on each iteration, for example "allow `ticketing_createIssue` for this script run". Sofia then answers once for the whole loop.

The broker must still evaluate each call against that grant. A call to `ticketing_createIssue` during that run matches it. A call to a different tool falls outside it and is subject to the confirmation policy used for direct calls, because approving the script is not blanket approval.